**`wait_20261101` can't share `tools` with a custom `wait`**

The wait tool of the Claude API lets Claude wait for the results of async tool calls on models that support async tools:

```json
{ "type": "wait_20261101", "name": "wait", "max_wait_seconds": 600 }
```

A custom tool that happens to be named `wait` isn't accepted as a substitute, and `tools` can't hold both of them. An application that has such a custom tool must give it another name.